After a crash on `block["tool_name"].lower()`, an engineer at a parcel locker startup wrapped every field access in `try`/`except`. The code, an AI security server that returns verdicts for Inference hooks (offered only to Claude Enterprise organizations), is now hard to read.

The guarantees are specific enough to remove most of those wrappers. Four values are never null: every block's `type`, a `text` block's `text`, and a `tool_result` block's `content` and `is_error`. Other fields, including `tool_name` and `media_type`, can be `null` when unknown.

`tool_info`, the object saying who runs or provides a tool, works differently. It is never `null`. It is present on `tool_use` blocks in tool call frames, which are sent before tool calls run when **Validate tool calls** is on, and is left out elsewhere.

```python
if block["type"] == "tool_result":
    output = block["content"]
    tool = (block.get("tool_name") or "").lower()
elif block["type"] == "tool_use" and "tool_info" in block:
    runner = block["tool_info"]["type"]
```